A document control clerk is told that a specification needed for a supplier quote request could not be located, and needs to know where to look. The missing-items list from the supplier-quote-request skill in Claude for Manufacturing gives each item four parts: what is absent, why it matters, where it should have come from, and the search that did not find it.

The list is meant to be specific enough to act on, as in "no material specification found; the drawing title block references SPEC-QS-114 which is not in the library" rather than "material spec missing." A document search that came back empty is reported as *not found by search*. That is not proof that the document does not exist, so the clerk can still look where the search did not.